Priya runs operations analytics at a logistics company, and she wants Claude to work with her company's data along with the context her analysts already rely on. She goes looking in the Claude marketplace on claude.com and finds DataHub, listed there as a plugin with the tagline "Connect AI agents to enterprise data & context." The plugin is built around DataHub's MCP server, which offers AI agents a set of named tools, such as get_entities and get_lineage, for working with an organization's data. To start using it, Priya selects "Add to Claude" on the DataHub listing page at claude.com/marketplace/plugins/datahub, a link that opens in a new tab.